Close Day 2 (T+2) is the second of five close days after month-end in the `close-management` skill's checklist, part of the finance plugin in Anthropic's knowledge-work-plugins repository. On this day the team completes revenue recognition entries and deferred revenue adjustments, posts all remaining accrual journal entries, and completes the accounts receivable (AR) and accounts payable (AP) subledger reconciliations. It records inventory adjustments if applicable, posts foreign exchange (FX) revaluation entries for foreign currency balances, and begins the balance sheet account reconciliations.